**Q: Isn't the Claude Code CLI just bundled JavaScript under the hood?**

It ran that way earlier, but version 2.1.113 changed it. In that release the command-line interface switched to spawning a native Claude Code binary instead of bundled JavaScript. The binary is delivered through a per-platform optional dependency. Anthropic's changelog records the change as: "Changed the CLI to spawn a native Claude Code binary (via a per-platform optional dependency) instead of bundled JavaScript". A description of the CLI as bundled JavaScript matches the arrangement before 2.1.113, while from that version the CLI launches the native binary.